Two values sent under one name, or a client-set header replaced by something else, are both possible outcomes when a Claude API request built with the Anthropic Java SDK gains extra parameters. The duplicate can arise when the builder already holds that name, and the replacement can arise when the name matches a value that the client sets. Both effects come from the `putAdditional` builder methods for undocumented parameters, such as `putAdditionalHeader()`. Security is the reason to restrict these methods to input data that is trusted.